**My RAG bot gives wrong answers. How do I tell whether search or answer writing is to blame?**

I'm new to this, and one overall score tells me very little.

**Answer:** Measure the two separately, as the Claude Cookbook's "Retrieval augmented generation" (RAG) guide from July 2, 2024 does for its baseline in Python:

```python
avg_precision, avg_recall, avg_mrr, f1, precisions, recalls, mrrs = evaluate_retrieval(
    retrieve_base, eval_data, db
)
e2e_accuracy, e2e_results = evaluate_end_to_end(answer_query_base, db, eval_data)
```

Both functions are defined in the guide. `evaluate_retrieval` compares the chunks that `retrieve_base` returns with each question's known correct chunks, and it yields precision, recall, F1 and mean reciprocal rank (MRR). `evaluate_end_to_end` generates an answer with `answer_query_base` and asks a Claude judge to compare it with the reference answer. The argument order differs: `eval_data, db` in the first call and `db, eval_data` in the second.